The summarization call in on-demand compaction, a beta Claude API feature triggered by the `compaction` parameter, takes its configuration from the request that asks for the summary. It uses that request's model, system prompt, tools and thinking settings. Tool definitions are read during the call, but no tool is ever run while the summary is being produced.